**Does the built-in browser replace my Chrome extension as the default?**

*I've used the Claude in Chrome extension for a while. Now that Claude Desktop has its own browser, I figure it took over and my tasks will go there instead. Right?*

It didn't take over. If you already use Claude in Chrome, the extension that lets Claude work in your own Chrome browser, it remains your default. The built-in browser, which opens beside your conversation in Claude Desktop, is the default only for people who don't already use Claude in Chrome.

Neither default is permanent. You can change it at any time with the **Preferred browser** option in Settings.